**I remember that turning on thinking in the Claude API rules out forcing a tool. Is that still the case with adaptive thinking? And if forcing works, will I see Claude's reasoning before the call?**

That rule describes manual extended thinking (`thinking: {"type": "enabled"}`), which allows only the `auto` and `none` types of `tool_choice`. Adaptive thinking (`thinking: {"type": "adaptive"}`), the mode in which Claude determines when and how much to think, does accept forced tool use. Certain models are exceptions, so confirm that yours accepts it before depending on it.

You won't see reasoning first, though. On a model that accepts it, a forced tool call skips thinking. The response begins with the tool call and contains no `thinking` block, so your parsing code should select blocks by `type` and not expect thinking at the start.